Enterprise Search is a Claude feature that provides a dedicated project for searching across an organization's knowledge sources. A project in Claude is a dedicated workspace, and this one is devoted to search. Enterprise Search is one of the features that expand Claude's reach, together with connectors, which link Claude to tools, and Research, which runs multi-source investigations.